**Scroll shortcuts in Claude Code fullscreen rendering**

Fullscreen rendering, a research-preview display mode for the Claude Code CLI, handles scrolling inside the app. It provides these controls:

| Input | Result |
| :- | :- |
| `PgUp` / `PgDn` | Move up or down by half a screen |
| `Ctrl+Home` | Go to the start of the conversation |
| `Ctrl+End` | Go to the latest message and turn auto-follow back on |
| Mouse wheel | Move a few lines at a time |

Auto-follow is the behavior that keeps the view at the bottom as new output arrives.